To use the best-suited model for each task in an app build, the work can be divided among agents. One main agent reasons about the build as a whole, and subagents, which are agents that take on smaller pieces of work, receive the tasks it hands out. This is the agentic architecture behind Lovable. Alexandre Pesant, who leads product at Lovable, called it a harness around a main agent that uses subagents for orchestration.